A run of failed checks on uploaded files can end prompt and tool call inspection too in a Claude Enterprise organization that uses Inference hooks to get allow or deny verdicts from its AI security server. The reverse also holds: sustained prompt check failures can halt the beta file checks. Both effects have one cause. Inference hooks count file, prompt and tool call check failures toward a single circuit breaker, and its trip shuts off all kinds of checks.